A freelance data analyst brings her laptop to a client's office. Her script calls the Claude API with her own key and ran fine at home that morning, but on the client's network every call returns a 403:

```json
{
  "type": "error",
  "error": {
    "type": "permission_error",
    "message": "Access restricted by network policy. Contact IT Administrator.",
    "error_code": "tenant_restriction_violation"
  }
}
```

This response comes from Tenant Restrictions, a feature for Enterprise plans and Console organizations that limits a network to approved Claude organizations. The client's proxy injects an allowlist header, `anthropic-allowed-org-ids`, and her organization isn't on it. The error type `permission_error` with the code `tenant_restriction_violation` identifies that case. As the message says, the person to contact is the client's IT administrator, who controls which organization UUIDs the header lists.